A real-time transcript of a Zoom meeting can be produced by streaming the meeting's audio to AssemblyAI or Whisper. To obtain that audio with the Zoom Meeting SDK for Linux, a bot first joins the meeting, then calls `StartRawRecording`, and then subscribes to audio. The Zoom plugin's `meeting-sdk/linux` skill describes this pipeline among its production architectures and names it the transcription bot.